An engineer at an asset manager runs meeting preparation in a managed-agent session, where nobody has PowerPoint or any other Office application open. The advisers still want slides at the end. He wonders how a deck gets made when there is no live presentation to edit.

The pptx-author component of the Meeting Prep Agent plugin, listed in the Claude marketplace on claude.com, is intended for this case. It produces a .pptx file on disk instead of driving a live PowerPoint document. This way of working is called headless: the file is written without operating an open application. Because pptx-author is meant for managed-agent sessions with no open Office app, the engineer's setup matches its purpose, and the output is a saved .pptx file.